**"I started it yesterday." "There's nothing here."**

Two admins at a warehouse-robotics company disagree. Nadia says she began connecting their Google Cloud project to Anthropic before leaving work, and her screen lists it. Her colleague Ben sees the project as not connected at all.

Both are right. In the Verification Portal, where cloud accounts are linked, an attempt is stored only in the browser that made it until verification succeeds, so other admins see the account as not linked. Nadia should open the account from the **Linked accounts** page in her browser and act on its status:

| Status | Click |
| --- | --- |
| **Waiting for verification** | **Continue verification** |
| **Verification failed** | **Retry verification** |

Either status means that the account isn't linked yet. The same applies to an AWS account or an Azure subscription.